Late in the day, Lucía clears her furniture shop's approvals quickly and tends to confirm whatever appears. She wonders whether, after turning down a customer's demand for money back, she could end up paying it with a careless yes.

The ticket-deflector skill in Anthropic's Small Business plugin guards against this in its refund-denial example, `deny-refund-request.md`. The workflow has a step called the refund approval prompt, in which the owner is asked to confirm a refund. In this example the step is skipped: no refund is being issued, so no prompt is shown. The example gives the rule and its reason: "Never show a refund confirmation for a declined request; it invites an accidental yes."

The owner still reviews and approves the reply itself. After that approval, the workflow moves to sending the email via Gmail and logging a HubSpot note.